**Comparison: subagents that only read and subagents that also write**

Subagents are specialized Claude instances, each given its own context window and tool access. The subagent templates reference in the claude-automation-recommender skill (claude-code-setup plugin for Claude Code) arranges that access in cumulative levels: Read-only (Read, Grep, Glob) for reviews and analysis, Writing (those plus Write) for code generation and docs, and Full (those plus Bash) for migrations and testing. Four templates, all set to the sonnet model, match the first two levels exactly.

| Template | Tools | Purpose |
|---|---|---|
| security-reviewer | Read, Grep, Glob | Catches OWASP vulnerabilities, auth issues, data exposure |
| ui-reviewer | Read, Grep, Glob | Catches accessibility issues, UX problems, responsive design gaps |
| test-writer | Read, Write, Grep, Glob | Generates tests matching project conventions |
| api-documenter | Read, Write, Grep, Glob | Generates OpenAPI specs and endpoint documentation |

The two reviewers report on code without the Write tool. For security-reviewer the reference gives the reason as "read-only for safety," and recommends it where there is auth code, payment processing, user data handling or API keys in code. The ui-reviewer is suggested for a React, Vue or Angular frontend, a `components/` directory, or a user-facing UI that is more than an API project.

The two generators carry Write. Low test coverage, an existing `tests/` or `__tests__/` suite, or jest, pytest or vitest in the dependencies trigger test-writer. The api-documenter responds to REST endpoints such as Express routes or FastAPI paths, `.graphql` schema files, an existing `openapi.yaml` or `swagger.json`, or routes that lack docs.